**Q: A customer emailed us their bucket name this morning. Can I attach it to their EFS user profile right away?**

Only if two things have already happened. For Enterprise Frontier Safeguards (EFS, in beta) on Claude Models on Google Cloud (Google managed), the end customer must prove that they own the Google Cloud project holding the bucket, and Anthropic must approve that end customer. Until both are complete, setting the bucket through the data controls API (beta) returns a 400 error. An end customer's own encryption key is subject to the same prerequisites.

If this is your first customer-held key or bucket, ask your Anthropic account team for the full steps before making any calls.